A technical lead named Tomasz has a team of JavaScript developers and wants to know whether they could read a sample agent chat project without learning a new stack first. He also wants to know where the agent itself runs.

For Simple Chat App, a demo in the GitHub repository anthropics/claude-agent-sdk-demos, the architecture has three parts:

- **Frontend:** React, Vite and Tailwind CSS.
- **Backend:** Node.js, Express and WebSocket, through the `ws` library.
- **Agent:** the Claude Agent SDK, integrated directly on the server.

The last point answers his second question. In this demo the SDK sits inside the backend, with no service of its own. For production, the demo's README suggests considering a move of the SDK into a separate container or service for better security isolation, since the agent has tools such as Bash, file system operations and web requests.